**Deleting a Claude Tag domain entry fails with `400`: is it read-only?**

An update or a delete aimed at a read-only domain entry is refused by the Claude Tag API with status `400`. The place to edit or remove such an entry is claude.ai, and your Anthropic account team is who to ask if the entry isn't listed there. In this beta API for Claude Enterprise organizations only, you can confirm the cause from the message "the Bundle Domain is read-only" and the error code `domain_read_only`.